**We've stopped using one of the MCP tokens in our vault, but the others are still needed. I thought delete and archive only applied to whole vaults. Can I act on just that token?**

Yes. In Claude Managed Agents (beta), each secret in a vault is a credential, and credentials have their own delete and archive operations, which are distinct from each other:

```
DELETE /v1/vaults/{vault_id}/credentials/{credential_id}
POST   /v1/vaults/{vault_id}/credentials/{credential_id}/archive
```

The first line is DeleteCredential and the second is ArchiveCredential. Each targets the one credential named by `{credential_id}`. In Python and TypeScript, the SDK methods are `client.beta.vaults.credentials.delete` and `client.beta.vaults.credentials.archive`. Raw HTTP requests need the `anthropic-beta: managed-agents-2026-04-01` header.